**I never remember search query syntax. Do I have to learn it to run searches with the Sourcegraph plugin in Claude Code?**

No. The plugin's `/sourcegraph:sg-search` command runs a Sourcegraph search and accepts either natural language or keyword syntax, so an ordinary sentence is a valid query. The marketplace listing's own example is a plain request to locate the callers of a function named `parseConfig`:

```
/sourcegraph:sg-search find all callers of parseConfig across our Go services
```

Keyword syntax remains an option in the same command for people who prefer it. Set the `SOURCEGRAPH_ENDPOINT` and `SOURCEGRAPH_ACCESS_TOKEN` environment variables before running it.